**Decision guide: customer-managed keys for an Anthropic Workspace, by platform**

The `anthropic_workspaces` data source in the Anthropic Terraform provider returns two encryption attributes for each Workspace. `external_key_id` is the ID of the customer-managed encryption key (CMEK) configuration that encrypts the data stored for the Workspace. `compartment_id` identifies the Workspace's encryption compartment. Setting `external_key_id` requires CMEK to be enabled for the organization, and key configurations are created with the External Keys API. The remaining requirements depend on where the key lives.

**If the key is on GCP or Azure:** Anthropic enforces the compartment binding automatically. The `compartment_id` need not be referenced in the key configuration.

**If the key is an AWS KMS key that isn't bound to a user profile:** reference `compartment_id` in the KMS key-policy condition, which scopes the key to that compartment.

**If the organization is not on Claude Platform on AWS:** the required key configuration, described in the CMEK integration guide, includes a separate value used during key validation.

**If the organization is on Claude Platform on AWS:** no separate validation value exists. The organization's own key is validated against the Workspace's own `compartment_id` when it is attached, so a key policy that uses the compartment condition needs that value added before attachment. A key-policy problem is reported as an error on the attaching request. On this platform the `external_key_id` for an AWS KMS key is the key's ARN, and the organization's own key must be a single-Region key in the Workspace's Region. A key outside the Workspace's AWS account can be attached only by updating an active Workspace.